Bounding a number with `minimum` or `maximum`, requiring a step with `multipleOf`, and limiting text with `minLength` or `maxLength` are ordinary JSON Schema techniques. So are complex constraints on arrays and recursive schemas, which refer back to themselves. None of these is supported by the Claude API feature that makes responses follow a schema, which is called structured outputs.